SEP-2596, created 2026-04-17, sets twelve months as the minimum deprecation window for Model Context Protocol (MCP) features. The figure is a floor and not a deadline. Removal under the policy is permissive rather than automatic, so Core Maintainers may leave a feature in the Deprecated state for longer, for as long as the ecosystem needs. An active security risk is the exception that can shorten the floor, through expedited removal, to no less than ninety days.